**What the MCP server does when a Managed Agents agent presents a token**

When a Claude Managed Agents agent reaches your MCP server with a bearer token, apply the validation you already use for access tokens. The grant-specific checks, such as the `typ` header, customer issuer and `jti` replay test, happen earlier at your authorization server. There, Anthropic exchanged a signed JWT identifying the agent, called a workload authorization grant, for this token. The grant flow is a beta that you must request.